**Q: Two MCP headaches in Claude Code: I don't want my claude.ai servers showing up, and the OAuth login for another server never gets back to localhost. Any fixes?**

Claude Code 2.1.63 (February 28, 2026) addressed both.

To opt out of making claude.ai MCP servers available, that release added an environment variable, which you set to `false`:

```
ENABLE_CLAUDEAI_MCP_SERVERS=false
```

For the login problem, it added a manual URL paste fallback to MCP OAuth authentication. The flow normally finishes through an automatic localhost redirect. When that redirect doesn't work, you can paste the callback URL yourself to complete authentication. The two changes are independent: the variable concerns claude.ai MCP servers, while the paste fallback concerns finishing an OAuth sign-in.